**Writing a smoke test: I send a single user message with the thinking binding beta turned on. What should I assert about `input_transformations`?**

Assert that it's empty. The `thinking-binding-controls-2026-08-01` beta header adds `input_transformations` to Claude API responses. The prefix check applies to thinking blocks that you send back, testing whether the `system`, `tools`, and messages before them are unchanged. An opening turn contains no earlier thinking, so there's nothing to check and the array has no entries, even with `prefix_mismatch_behavior` set to `"drop_block"` on Claude Opus 5.6.

In the Python SDK:

```python
assert len(response.input_transformations or []) == 0
```

Such a test says nothing about how your code handles a mismatch. For that, you need a conversation that already holds a thinking block.